**Worked example: from a task list to one commitment**

Marta, an office manager, has reached the end of Claude Academy's AI Capabilities and Limitations course. The last exercise sends her back to her task list from Lesson 1, which holds three items: drafting a weekly team update, summarizing vendor proposals, and planning an office move.

She works with the course's mental model. In it, four properties of AI are each treated as a continuum, and characteristic failures are understood as places where properties intersect. For each of her three tasks, Marta jots a quick gut-read of where it falls on all four continuums, then notes which mitigations it might need.

The exercise now asks for one task and one change to make this week. The course suggests four kinds of change, and Marta sketches how each could look in her work:

- **Verification step:** compare the prices in each vendor summary with the original proposal.
- **Standing-context setup:** prepare background about her team once and reuse it for every weekly update.
- **Checkpoint:** stop and review the move plan after the timeline is drafted, before going further.
- **Stating the goal, not just the format:** replace "give me five bullets" with a request that also explains that the summary will be used to shortlist two vendors.

All four look useful, but the commitment is to a single change. Marta picks the vendor summaries and the verification step. Because the exercise says to write the change down, she records it: "This week, I will check every price in a vendor summary against the proposal before sharing it."